**How to change a trip with the Otto Travel plugin for Claude**

Otto Travel is a Claude marketplace plugin for business travel. By its listing's account, Otto searches, compares and completes a booking in the conversation, then handles the changes when plans shift. The steps below cover that last stage.

**1. Look up what is booked.** Otto provides trip details on demand, including flight times, hotel addresses and confirmation numbers. Ask for the detail you need before deciding what to change.

**2. Choose the change.** Under "Plans changed?" the listing names these options:

- reschedule a flight
- rebook a flight
- extend a hotel stay by a night
- cancel

**3. Ask in ordinary language.** All of these changes are made by asking. The suggested prompts on the listing are plain sentences that mention Otto by name, and two of them deal with changes:

- To move a flight to another day: "Have Otto move my Thursday flight to Friday"
- To stay longer: "Otto, extend my Chicago hotel one more night"

Each of those prompts identifies the existing booking with a short description, by its day in the first case and its city in the second, and then states the change. The first is phrased as an instruction that refers to Otto, and the second addresses Otto directly.

**4. Check the details afterward.** Since flight times and confirmation numbers are available on request, you can ask Otto for them again once the change is made.